When Claude Tag calls the Jira or Confluence HTTP API on an Atlassian Cloud site, the credential saved in the Jira & Confluence connector is added at the network boundary. The injection takes place outside the sandbox rather than within it. An admin asking which component attaches the Atlassian API token to Claude's calls is asking about the Agent Proxy.